**Troubleshooting: `404` from `GET /v1/organizations/webhooks`**

*Symptom.* A request to the Claude API to list organization webhook endpoints, a beta feature, comes back with `404`, as though the path were wrong.

*Check 1: the beta header.* Every call to this operation has to carry `anthropic-beta: webhooks-2026-10-07`. Leave it out and the API answers `404`, exactly as if the operation did not exist. Compare your request with this one:

```bash
curl https://api.anthropic.com/v1/organizations/webhooks \
    -H 'anthropic-version: 2026-10-21' \
    -H 'anthropic-beta: webhooks-2026-10-07' \
    -H "Authorization: Bearer $ANTHROPIC_API_KEY"
```

Of the two `anthropic-` headers shown, only `anthropic-beta` is required. The `anthropic-version` header is optional for this endpoint.

*Check 2: whether the feature is on for your organization.* Anthropic switches organization webhook endpoints on one organization at a time. Until that has happened for yours, a request with the right header still returns `404`. The status code is the same as in the first case, so confirm the header before concluding that the feature is off.

*Check 3: eligibility.* Organizations with HIPAA readiness enabled cannot use organization webhook endpoints, which are in beta. If your organization has that setting, the feature is not available to it.

*A related surprise: `200`, but an endpoint is missing.* This list is limited to endpoints that belong to the organization rather than to one of its workspaces. If the endpoint you expected is owned by a workspace, its absence from `data` is normal, and paging further through the results will not reveal it.